Two clients on the same model can hold identical funds, so matching holdings do not prove that a saved portfolio belongs to the household under review. For that reason a saved portfolio under a different name is never analyzed unless the advisor is asked. The search begins with a listing of the advisor's saved households and saved portfolios, which covers saved objects only and omits accounts synced from the custodian. This precedes the Step 2b analytics, which read a saved portfolio, in the portfolio-rebalance-review skill of Anthropic's Claude for Financial Advisors plugin.